**Separating fixed agent settings from per-call choices**

An agent that is ready to reuse keeps its stable configuration in one place and exposes only what varies between calls. The Claude Cookbook's chief of staff example, written with the Claude Agent SDK for Python, sets the system prompt, max turns, allowed tools and working directory inside `chief_of_staff_agent/agent.py`. Callers supply the rest through four parameters: `prompt`, `continue_conversation`, `permission_mode` (for instance `"plan"`) and `output_style` (for instance `"executive"`). The function that accepts them is `send_query()`, awaited as `result, messages = await send_query(...)`.

```python
from chief_of_staff_agent.agent import send_query
```